Reviewing a proposal to have AI agents update an old system, a finance partner asks what makes the token bill large or small. Anthropic's article "How to prepare for AI-driven code modernization projects" (September 23, 2026) says every effort is different but names four main cost drivers. The first is how much of the codebase has to be read versus changed. The second is how involved the certificate is, meaning the conditions a change must meet to count as correct; the authors say that in a regulated environment, verification rather than writing the change is usually the larger share. The third is how much new test writing and test repair the certificate demands. The fourth is how much reconciliation work comes from other teams merging around the modernization while the run is in progress.